Initializing the Zoom Contact Center Android SDK and setting its context is the first group of common methods in the Android Reference Map, a file in the contact-center skill of the partner-built Zoom plugin for Claude (anthropics/knowledge-work-plugins). The map assigns this job to two calls on the core type `ZoomCCInterface`, shown with their parameters elided:

```
ZoomCCInterface.init(...)
ZoomCCInterface.setContext(...)
```